Because agents created in the Claude Console belong to a feature that is still in beta, a beta header is required for that feature. The visual builder carries beta status, and so does Claude Managed Agents, the API it builds on. The header value ends in a date and must be written exactly as `managed-agents-2026-04-01`.